Real implementations, architectural decisions and demonstrated productivity improvements at Netflix, powered by Claude Sonnet 4.5, are what Anthropic says viewers will see in a session presented by Netflix engineering leaders and Anthropic's Applied AI team. Anthropic's description calls Netflix "one of the world's most sophisticated engineering organizations". The session is the webinar "Scaling AI Agent Development at Netflix", offered on demand on claude.com.